On a whiteboard, the team behind a Claude-based escape-room hint system has sketched one shared read-write role for Anthropic's access to its bucket. The real setup splits that job.

With Enterprise Frontier Safeguards (EFS) on Claude Platform, the Terraform file for a customer-held Amazon S3 bucket gives writing and reading of retained data to different IAM roles.

`ingest` writes. It holds `s3:PutObject`, `s3:AbortMultipartUpload` and `s3:ListMultipartUploadParts` under `slab/`, `media/`, `safeguards-data/slab/` and `safeguards-data/media/`. It has no S3 get or delete grant and cannot reach `slab-manifest/`.

`read` fetches. It holds `s3:GetObject` and `s3:GetObjectVersion` on those four prefixes plus `slab-manifest/` and `safeguards-data/slab-manifest/`. Its `s3:ListBucket` and `s3:ListBucketVersions` grants are limited to the same six prefixes by an `s3:prefix` condition.

The team can drop its sketch, apply the Claude Console's file as it is, and leave the roles and their policies unedited afterwards.